**Quick check: in the finance plugin's cash flow format, dividends paid and stock buybacks fall under financing activities?**

Correct. In the cash flow reference format of the financial-statements skill, part of Anthropic's knowledge-work-plugins repository, financing activities include proceeds from issuance of debt, repayment of debt, proceeds from issuance of common stock, repurchases of common stock, dividends paid and payment of debt issuance costs. Investing activities form a separate group that includes purchases of property and equipment, purchases of investments, proceeds from sale or maturity of investments, and acquisitions net of cash acquired. Each group also has a catch-all line, "Other investing activities" and "Other financing activities", before its net cash total.